**Q: I relied on `persistent` Monitor watches in Claude Code that never timed out. Now they end and Claude has to restart them. Bug?**

No, that was a deliberate change. Claude Code 2.1.271 (September 14, 2026) replaced the no-timeout `persistent` option of the Monitor tool, and from that release every Monitor watch had a deadline.

The maximum was 30 minutes. In single-prompt runs started with `-p`, the maximum was 10 minutes. In place of running indefinitely, a watch notified Claude to re-arm it, meaning to set the watch up again. For something that takes longer than the deadline, expect a series of re-armed watches instead of one open-ended watch.